`/dialer/call-lists/{callListId}` addresses one call list in the Zoom Auto Dialer API. According to the Auto Dialer reference in the Zoom plugin for Claude, it accepts three methods:

```
GET    /dialer/call-lists/{callListId}
PATCH  /dialer/call-lists/{callListId}
DELETE /dialer/call-lists/{callListId}
```

GET retrieves the list (`GetCallListbyID`), PATCH updates it (`UpdateCallList`), and DELETE deletes it (`DeleteCallList`). All three fall under the Call List Management tag.